To save setup time, a DevOps engineer points his new load-test copy of the Claude apps gateway at the Postgres database that the team's pilot has used for a month. He turns on `load_test_mode`, the block that returns canned replies without calling a model provider, and the gateway won't start, even though it runs the required Claude Code v2.1.282 or later.

The refusal comes from the database. With `load_test_mode` on, the gateway refuses to start against a database in which any developer has already spent anything, and the pilot's developers have recorded spend there.

The load-test deployment needs its own empty database. He creates one and points the `store` section of the test `gateway.yaml` at it, referencing the URL through an environment variable so the secret stays out of the file:

```yaml
store:
  postgres_url: ${GATEWAY_POSTGRES_URL}
```